**`BetaAutoResumeMiddleware` (Anthropic Ruby SDK)**

`BetaAutoResumeMiddleware` is a middleware class that the Anthropic Ruby SDK gained in version 2.25.0 on 2026-12-22. It shipped in the same release as the SDK's support for resumption, the beta Claude API feature that continues a response that stopped at a limit. Version 2.25.0 also changed threads, giving them the ability to resume a turn from its token.